Before wiring a size check into a planetarium's visitor Q&A kiosk, a Python developer wants the smallest possible working call, with a known answer to compare against.

Token counting in the Python SDK fits in a few lines. The method `client.messages.count_tokens(...)` belongs to an `anthropic.Anthropic()` client and takes arguments such as `model`, `system`, `tools` and `messages`, structured as they are for creating a message.

```python
client = anthropic.Anthropic()

response = client.messages.count_tokens(
    model="claude-opus-5-6",
    system="You are a scientist",
    messages=[{"role": "user", "content": "Hello, Claude"}],
)

print(response.json())
```

With `claude-opus-5-6`, this system prompt and greeting produce:

```json
{ "input_tokens": 14 }
```

The response holds one total, in the `input_tokens` field. The developer then swaps in the kiosk's own system prompt and visitor questions, keeping in mind that the total is an estimate.